Tomás is wiring up a tool that lets an assistant queue drawing sets for an engineer's stamp. He wants the Claude Messages API to hold Claude's input to his schema, but he can't remember where the switch goes and has it typed in among the schema's keywords.

The feature is strict tool use, and it needs two lines. The flag `"strict": true` belongs at the top level of the tool definition, beside `name`, `description` and `input_schema`, outside the schema. Inside the schema, every object needs `"additionalProperties": false`, which bars fields that the schema doesn't name.

```json
{
  "name": "queue_stamp_request",
  "description": "Queues a drawing set for a professional engineer's stamp.",
  "strict": true,
  "input_schema": {
    "type": "object",
    "properties": {
      "drawing_set_id": {"type": "string"},
      "revision": {"type": "integer"}
    },
    "required": ["drawing_set_id", "revision"],
    "additionalProperties": false
  }
}
```

Tomás moves the flag up beside `name` and adds the setting as the schema's last line.